**If I allowlist my docs site, can the grader in an outcome-driven session look things up there while it grades?**

It can't. In Claude Managed Agents (beta), the grader used by outcome-driven sessions runs with neither `web_search` nor `web_fetch`. The domain settings on the agent toolset make no difference to that. Adding your site to `allowed_domains`, the list of the only hosts a web tool may reach, controls the agent's own web tools and does not hand those tools to the grader. Trimming `blocked_domains`, or leaving both lists unset, has no effect on the grader either. Plan your outcome-driven session on the basis that the grader will not search the web or fetch pages through these tools.